Listing blurbs at a real-estate portal are written by Claude through the Claude API today, but next quarter the service moves to Microsoft Foundry, and a sister site already runs on AWS. The lead developer hesitates to build per-request monitoring that might not survive the move.

OpenTelemetry tracing in the Anthropic SDK, which emits a span (a record of one operation) for each request the SDK sends, is stable on every destination under discussion:

- Claude API
- Microsoft Foundry
- Amazon Bedrock
- Amazon Bedrock (bedrock-runtime)
- Claude Platform on AWS
- Claude Models on Google Cloud (Anthropic managed)
- Claude Models on Google Cloud (Google managed)

The portal can adopt it now and keep it after migrating, and the sister site can use it through any of the three AWS options. The SDK emits the spans within the application, and the application's OpenTelemetry exporter forwards them to the observability platform.